**Calling on a more capable model without handing over the task**

Some subtasks in a Claude Managed Agents (beta) session benefit from a stronger model's judgment while the session's agent keeps doing the work. That model doesn't go into `predefined_agents`, which holds agents that work is handed to. Name it in a separate setting of the `multiagent` block, `"advisor": {"type": "enabled", "model": "<model id>"}`, and the primary thread (the session-level event stream) can consult it in the middle of a turn. No other thread can, usage is charged at that model's rates, and Amazon Bedrock has no advisor models.